# Glossary: terms used in connector sign-up with Claude

Several similar-sounding terms appear when a developer lets people sign up from a connector. Signing in with Claude is in beta, so the behavior described here can change.

**Sign-up from a connector.** The feature that lets a new user create an account in your application, using Claude, at the moment they add your connector in Claude.

**Continue with Claude.** The option that a dialog box offers when a person adds your connector from the Connectors Directory or from a chat suggestion.

**Claude's request.** The outer of two separate requests. Claude directs it to your authorization server to ask for access to the person's account with you.

**Your sign-in request.** The inner request, made while the outer one is in progress. You send it to `auth.claude.com` to learn who the person is.

**Claude's approval page.** The page on which the person approves your sign-in request.

**Permission screen.** A page that you must provide, where a person lets an OAuth client such as Claude access their account with you.

**`sub`.** The identifier that an OAuth app in the Claude Console gives a person. It differs from one app to another, so a product and a connector that use two apps can end up with two accounts for one individual. Use a single app for both.

**Test server.** A required copy of your connector and its authorization server that your listing doesn't use. Testing and review also call for a Console Admin who manages your listing on claude.ai with the same Claude account.